A vault secret, an uploaded file or a prompt can end up readable in a terminal log when the Anthropic CLI (`ant`) traces its Claude API traffic. Bodies are never masked in that trace, and neither are response headers. Among request headers, only a fixed set is hidden (`Authorization`, `X-Api-Key`, `Cookie` and a few more), so a token supplied through `ANTHROPIC_CUSTOM_HEADERS` stays visible. The trace goes to stderr, and the global flag that produces it is `--debug`. Its output needs checking before it is shared.